A Claude Enterprise CMEK key (customer-managed encryption key) encrypts chat attachments, project attachments, Cowork in Claude Desktop, Office agents including Claude for Outlook, and Claude Science, which is in beta. Backups and snapshots inherit the key. Coverage of Security posture attestations is partial: the comments are encrypted with the organization's key, and the rest of each attestation is not.